A small software studio hosts its installer on three mirrors, and its support bot only needs to hand customers one link that works. Today the bot tests every mirror, one model turn at a time, even when the first mirror is fine.

Programmatic tool calling on Claude Platform removes the wasted checks. Claude writes a script that runs in a code execution container and calls the studio's tool from inside a loop. Once a mirror reports healthy, `break` ends the loop and the remaining calls never happen. A supported model such as `claude-opus-5-6` can write Python like this:

```python
endpoints = ["us-east", "eu-west", "apac"]
for endpoint in endpoints:
    status = await check_health({"endpoint": endpoint})
    if status == "healthy":
        print(f"Found healthy endpoint: {endpoint}")
        break
```

The request needs the code execution tool at version `code_execution_20260120` or later, with that version listed in the `allowed_callers` of `check_health`. Claude Haiku 4.5 accepts that tool version but doesn't support programmatic tool calling.